**Resolving "This channel is shared among several Claude workspaces"**

Claude Tag's refusal "This channel is shared among several Claude workspaces, so Claude cannot respond here." is resolved by relocating the conversation. Move it to a Slack channel that belongs to a single workspace, or to a direct message (DM). Adjusting settings isn't a fix: when the Enterprise Grid workspaces sharing the channel are paired to different Claude organizations, Claude declines regardless of the guest policy or any scope setting.